Nikhil, a consultant, has Claude build a client deck in a task and notices more prompts than his chats ever showed. He uses Design and Slides in Claude Desktop on third-party (3P), in **Manual** mode.

From version 19.56994.0, Claude in a task asks before it creates a design or a deck and before the task first saves each one. After that first save, it can make small changes without asking. From version 20.24353.0, Claude also asks each later time it saves files to one, until Nikhil chooses **Allow for this task**, an approval option that, within limits, stops repeat prompts for the same kind of change in that task.

Some prompts remain. Claude asks before certain changes, such as uploading an image or a font, and before adding a file directly from his folders, unless his **Allow for this task** choice covers that file.